**I sent the profile header, so why a 400 with no error code?**

*Experienced with the Claude API, new to linked billing (beta). My request includes `anthropic-user-profile-id`, yet I get `400 invalid_request_error` and there's no error code to look up. Could the header be to blame?*

It could. The Claude API returns this codeless 400 when the value in `anthropic-user-profile-id` is malformed, or when it isn't the ID of one of your organization's user profiles. Compare the value with the profile that you hold for this customer and send that customer's user profile ID. A missing header is a different case: setting `bill_to: "user_profile"` without the header, on a request that doesn't use the customer's access token, returns `400 user_profile_required`.